With tool search, a Claude Platform agent avoids placing all of its tool schemas, say 50 of them, in context upfront. The developer marks those tools with this setting:

```
defer_loading: true
```

The developer also adds a tool search tool, and Claude uses it to discover the deferred tools on demand. Looking up a tool takes one extra turn, a small latency cost. In return, baseline context usage falls by a large amount.